Every time patient numbers jump, a logistics coordinator for several rural clinics finds out late, after shelves have run low and nurses are stretched. He wonders whether the figures clinics already record could give him warning. The International Rescue Committee (IRC) health team in Burkina Faso gets that kind of warning from multi-month trend analysis, which follows health indicators over several months rather than one. The analysis comes from an offline HTML dashboard that the IRC built with Claude Enterprise, into which staff load facility Excel files locally. Anthropic's case study on the IRC reports that the analysis caught a February 2026 respiratory infection spike of more than 25,000 pneumonia cases in one month. According to the case study, the team can now anticipate surges and plan staffing, supplies and outreach accordingly.